Turning a general-purpose agent into a specialist for one business function takes three components packaged together: skills, subagents and connectors. In Anthropic's desktop product for knowledge work, that package is called a plugin. Without one, Claude Cowork starts as a generalist, and Anthropic's deployment guide presents plugins as the way to customize it for every function.